A caterer subscribed to a paid Claude plan to write menus and client proposals during wedding season. Now that bookings have slowed, she is trimming expenses, and her method for dropping any service is to delete its app from her iPhone and consider it finished.

That method does not work for Claude. Uninstalling Claude for iOS, Anthropic's Claude app for iOS devices, does not automatically cancel an active paid Claude subscription. Cancellation is a separate task.

To end the subscription, she follows the Claude Help Center article "How do I cancel my paid Claude subscription?" at https://support.claude.com/en/articles/8325617-how-do-i-cancel-my-paid-claude-subscription.

To remove the app itself, she holds it down on the home screen until the menu options appear, selects "Remove App", and then selects "Delete App". Doing both leaves her with no app and no active subscription.